# Decision guide: which kind of MCP server should Claude connect to?

MCP (Model Context Protocol) servers give Claude tools, prompts and resources. They run either on the internet (remote servers) or on your own machine (local servers). The right choice depends on what Claude has to reach.

**You want to see which servers already exist.** Browse the MCP Registry, located at https://registry.modelcontextprotocol.io/, which shows the servers published to it. An existing remote server from a third-party developer is added to Claude as a Custom Connector, in Claude Desktop or in Claude in a browser. Verify its authenticity first, and use it only if its source is trusted.

**The tool or service is proprietary.** A developer can build a custom remote MCP server to integrate Claude with proprietary tools and services. Claude connects to that server through a Custom Connector, just as it does for a third-party one.

**Claude needs direct system access.** Connect Claude Desktop to a local MCP server. A local server has to be installed and configured on each device, whereas a remote server is available from any MCP client with an internet connection.

**The work spans several services.** There is no need to pick only one remote server. Claude can be connected to multiple remote MCP servers simultaneously, with one Custom Connector added for each. A team could, for instance, connect a third-party server for its project management tool alongside a server that it built for an in-house service.

Remote servers are well suited to web-based AI applications, to integrations that emphasize ease of use, and to services that require server-side processing or authentication.